One mistaken statute number or deadline saved in the CLAUDE.md configuration of Anthropic's `regulatory-legal` plugin would carry into every output the plugin later produces. That is why legal facts supplied by the user are to be verified, where Claude can sanity-check them, while setup is still under way. Spotting the mistake then is ranked among the product's "highest-leverage moments" by the plugin's cold-start-interview skill in the `claude-for-legal` GitHub repository.